A lab's research software engineer ships a Claude Code plugin from the root of her marketplace repository. It depends on a helper script vendored as a git submodule, and after install the `vendor/tool` directory is empty. She has been telling users to copy the files in by hand.

The manual copy isn't needed. Claude Code fetches only submodules that it can tell hold plugin files (before v2.1.295 it fetched them all), and it can't see paths that a script constructs while running. She should write one path into the submodule in full, in a place Claude Code reads, for example in a hook command:

```text
${CLAUDE_PLUGIN_ROOT}/vendor/tool/run.sh
```

Once such a path is visible, Claude Code fetches every submodule in the repository for that plugin, not only the one the path names.